Encrypting a workspace with a key you control, as part of Enterprise Frontier Safeguards (beta) on Claude Models on Google Cloud (Anthropic managed), has one prerequisite and one permanent consequence. The consequence is that the workspace gets Access Transparency, a record of Anthropic personnel access to covered data, as soon as the key is attached, with no way to switch it off later. The prerequisite is an organization-level one: customer-managed keys have to be turned on.